The exit condition in a vineyard's harvest-planning script is familiar: stop when Claude calls no tool. After a ripeness model was moved to the background, the script began quitting right after Claude announced that the model had started.

With async tools on the Messages API, a slow call is answered with `status: "running"`, and Claude may then end its turn with text only. That is normal and doesn't end the work. While a call is running, store the response, wait up to an idle limit for a call to finish, and send the late results in the next request. From Anthropic's Python loop:

```python
calls = [block for block in response.content if block.type == "tool_use"]
if not calls:
    add_response(response.content)
    late_results = take_finished(MAX_IDLE_SECONDS)
    if not late_results:
        return
    add_results(late_results)
    continue
```

`add_response` stores the response, `take_finished` waits for finished calls, and `add_results` adds them as a `user` message. `MAX_IDLE_SECONDS` is 1800 there. The loop returns only if no late result arrives.